The privilege-log-review skill in Anthropic's claude-for-legal litigation-legal plugin attaches a ⚠️ flag to privilege log entries whose status is uncertain, and it specifies what each flag must contain. A flag records the specific open question that the attorney has to answer and the evidence cutting each way, for and against privilege. The stated aim is to let the attorney decide without re-reading the document cold.